**Uneven call timing and dropped slots with churning sessions**

Calls that drift from a steady schedule, together with a nonzero `droppedSlots` count, can point to slow or failing connects in an MCP Inspector load test that cycles sessions. The rate there governs each session's whole turn, including the time to connect, so a sluggish handshake moves calls away from their even spacing, and a failed or late connect can cost a slot. That is the effect of combining `--load-rate` with `--load-churn`.